`skill_name_taken` is a 409 `error_code` from Create Plugin (`POST /v1/organizations/plugins`) in the Claude Plugins API for Claude Enterprise organizations. It applies to a Plugin going into the organization's library marketplace, the destination used when `marketplace_id` is omitted. The upload is refused because one of the Plugin's skills has the same name as an organization skill that this API does not list. The conflicting name is in `details.skill_name`. Renaming the skill resolves it, and so does removing the organization skill in claude.ai.